**Q: The comps-analysis skill in anthropics/financial-services points to a sample spreadsheet. So every comps sheet Claude builds should look just like it?**

A: That isn't the intent. The skill refers to an example comparable company analysis at `examples/comps_example.xlsx`, but it tells Claude to treat example files as something to learn from. They are for understanding the structural hierarchy (how the parts of the sheet flow), the level of rigor expected in statistical depth and documentation, and principles such as clear headers, transparent formulas and audit trails.

The skill explicitly tells Claude not to reproduce an example's format or metrics exactly, not to copy its layout without considering context, and not to apply the same visual style regardless of audience.